**Where session memory lives in HIPAA-configured Claude Code and Cowork**

What Claude Code and Cowork remember under the HIPAA configuration is stored on the member's own computer, never synced to the member's account, and left in place until a person deletes it. The HIPAA configuration is the Claude Enterprise setting that covers local sessions under Anthropic's Business Associate Agreement (BAA). This memory can be used with protected health information (PHI) because the BAA covers it. In Claude Code the feature is auto memory, and in Cowork it is project memory.